Every thirty seconds, Oluwaseun's chat client asks a connected server for its full set of tools again, in case a colleague added or removed one. She would rather be told when something changes.

The Model Context Protocol (MCP) 2026-07-28 schema has a message for that purpose: `ToolListChangedNotification`, with the method `notifications/tools/list_changed`. It travels from server to client and says that the list of tools the server offers has changed.

It does not arrive unprompted. The notification is delivered only on a `subscriptions/listen` stream, and only when the client requested it through the `toolsListChanged` filter field. It is also optional for servers. Oluwaseun therefore sends a `subscriptions/listen` request with `toolsListChanged` in its filter, then checks the server's `notifications/subscriptions/acknowledged` message to see whether the server agreed to honor that type.